**`onService:error:detail:` (deprecated)**

`onService:error:detail:` is deprecated in the Zoom Contact Center iOS SDK. The deprecation note in the iOS reference map of the Zoom plugin says to use `onService:error:detail:description:` in its place. The Zoom plugin is a partner-built Claude plugin for planning, building and debugging Zoom integrations, and it is published in Anthropic's knowledge-work-plugins repository, where the map is part of the contact-center skill.

Deprecated:

```
onService:error:detail:
```

Replacement:

```
onService:error:detail:description:
```